**Permissions for reading AWS Secrets Manager from the Agent Proxy**

Two permissions cover reads of `aws-secretsmanager:` material by Claude Code's self-hosted Agent Proxy: `secretsmanager:GetSecretValue`, limited to the secrets the proxy uses, and `kms:Decrypt` on a customer managed key. Add nothing beyond these for that material, because every process on the VM is able to act as the same identity. Attach them to the identity that the proxy uses. In Kubernetes that is the pod's own IAM role, assigned through IRSA (IAM roles for service accounts) or EKS Pod Identity. On a VM it is the instance profile, except when another source provides the identity.